`Anthropic.Models.Files` is the namespace containing the Files API types in the Anthropic C# SDK for the Claude API. The calls that go with those types are made through `client.Files`. One such call downloads a file by its ID, held here in the variable `fileId`, with `client` standing for the SDK client:

```csharp
using Anthropic.Models.Files;

// Files API call: client.Files.Download(fileId)
```